Red Team Access is the Cyber Verification Program (CVP) tier, open to organizations only, for using Claude in authorized penetration testing, red teaming, and exploit development. An applicant must attest to six security controls: phishing-resistant multi-factor authentication (MFA), API keys replaced at least every seven days, company-domain accounts, organization-controlled devices, outbound network controls, and background checks. It then prepares evidence for its applicant category, such as in-house red team or testing firm. Matching a category doesn't guarantee approval.